`client.Beta.Organization.Workspaces.Archive` archives a workspace through the beta API of the Anthropic Go SDK. It takes a context, the workspace ID and an `anthropic.BetaOrganizationWorkspaceArchiveParams` value, then sends POST /v1/organizations/workspaces/{workspace_id}/archive. The return value is a `*anthropic.BetaWorkspace` plus an `error`. The `Workspaces` service has no `Delete` method alongside `Archive`.

```go
client.Beta.Organization.Workspaces.Archive(ctx context.Context, workspaceID string, body anthropic.BetaOrganizationWorkspaceArchiveParams) (*anthropic.BetaWorkspace, error)
```